**How many tools does Tseha expose to Claude, and what are they called?**

Tseha, listed in the Claude marketplace as a way to deliver an organization's development standards to Claude, exposes nine tools:

- `get_component`
- `get_component_updates`
- `get_standards`
- `get_style`
- `get_style_tokens`
- `list_components`
- `list_packages`
- `list_projects`
- `search_components`

Five of the names begin with `get_`, three begin with `list_`, and one, `search_components`, begins with `search_`. Tseha is read-only and scoped per project. The information it provides covers components, design tokens, development standards, package definitions and component updates.